# Reading the Loss in scvi-tools Training

The Bio-Research plugin in Anthropic's GitHub repository anthropics/knowledge-work-plugins contains an scvi-tools skill, and that skill has a troubleshooting reference at `bio-research/skills/scvi-tools/references/troubleshooting.md`. The reference covers training issues, batch integration issues, and problems specific to scANVI, totalVI, PeakVI, MultiVI and DestVI. Its three training problems can each be recognized from how the loss behaves. In the code below, `sc` is scanpy, `adata` is the AnnData object and `model` is the scvi-tools model.

**The loss becomes NaN.** The guide attributes this to numerical instability, bad data or learning rate issues. It first filters problematic cells and genes, then removes cells with zero counts, and then relies on gradient clipping, which it says is built into scvi-tools.

```python
sc.pp.filter_cells(adata, min_genes=200)
sc.pp.filter_genes(adata, min_cells=3)
adata = adata[adata.X.sum(axis=1) > 0].copy()
model.train(max_epochs=200, early_stopping=True)
```

**Training does not converge.** Insufficient epochs, poor hyperparameters or data issues are the listed causes. The guide recommends a longer run and a plot of the ELBO values that the model's history records for the training and validation data, with epochs on the horizontal axis.

```python
import matplotlib.pyplot as plt
model.train(max_epochs=400)
plt.plot(model.history['elbo_train'])
plt.plot(model.history['elbo_validation'])
```

**Validation loss increases.** This is overfitting, and the guide blames a model that is too complex or was trained too long. Three fixes are given: early stopping, regularization through dropout, and a simpler network.

```python
model.train(early_stopping=True, early_stopping_patience=10)
model = scvi.model.SCVI(adata, dropout_rate=0.2)
model = scvi.model.SCVI(adata, n_layers=1)
```